**Scrolling between your prompts in a Claude Code VS Code conversation**

To step back to an earlier prompt of yours in the Claude Code extension for VS Code, focus Claude and press `Ctrl+Alt+Up` (Windows/Linux) or `Cmd+Option+Up` (Mac). Stepping forward uses `Ctrl+Alt+Down` or `Cmd+Option+Down`. This navigation depends on Claude Code v2.1.339 or newer and on **New Look** (`claudeCode.newLook`), the extension's design setting, being turned on. The underlying commands are named **Go to Previous Prompt** and **Go to Next Prompt**.